A travel booking assistant shows a status line while it works, such as "I'll start with the hotel record." Its developer fills that line only from text in Claude's replies, and wonders whether remarks before a lookup can arrive some other way.

They can. On the Claude Messages API with adaptive thinking and tools, for example with claude-opus-5-6, a note written before a tool call arrives as a text block, or as thinking when it is a progress update. A text block carries prose in `block.text`, and a thinking block carries its content in `block.thinking`. Python code that wants both handles both types:

```python
for block in response.content:
    match block.type:
        case "thinking" if block.thinking:
            print(f"[thinking] {block.thinking}")
        case "text":
            print(f"[text] {block.text}")
```

The request sets `thinking={"type": "adaptive", "display": "summarized"}` so that thinking blocks have printable text.